Between patient visits, a clinical researcher gets gaps of five or ten minutes and rarely more. He has never used an AI tool seriously and assumes any training on the subject is aimed at programmers.

AI Fluency for Scientists (beta), a course on Claude Academy, is built for people in his position. Its audience is working scientists in the life sciences, whether their work is at the bench, computational or clinical, and it requires no prior AI experience. The lessons are short: each one takes 2 to 7 minutes, which fits the gaps in his day. Most lessons are hands-on exercises carried out in Claude, so he would spend much of that time trying things himself. A bench technician or a computational biologist in his department falls within the same intended audience.